**Q: I pressed `Esc` to cancel Claude Code's wait for my usage limit, and `quota_auto_resume_disabled` didn't fire. Isn't that what it's for?**

No. That `Notification` hook type doesn't fire when you press `Esc` or `Ctrl+C`, or pick **Don't continue automatically**. It fires when Claude Code ends its wait for a claude.ai usage limit without continuing your task, for one of these reasons:

* During a wait that Claude Code started on its own, `autoContinueAtUsageLimit` was turned off or the reset moved more than 24 hours away.
* The continued task kept hitting the limit.
* The continuation was blocked before it reached the model.

The `quota_auto_resume_disabled` type requires Claude Code v2.1.234 or later.